**We set `CLAUDE_CODE_AUTO_MODE_SERVER=0` on our developer machines, so I assume Claude Code will never ask the server about auto mode actions. Is that permanent?**

No, it has a date attached. The variable controls whether Claude Code asks the server to review auto mode actions, and `0` stops it asking. From February 16, 2027, Claude Code v2.1.345 or later ignores the `0` outside cloud sessions, so local sessions on those versions will no longer honor your value.

Minimum versions matter too. The variable requires Claude Code v2.1.271 or later, and on a direct connection to the Anthropic API it requires v2.1.281 or later. Confirm that your machines meet the minimum for the connection they use.